# Coordinated projects in the Claude Compliance API

Projects returned by the Claude Compliance API's "Get project details" endpoint, `GET /v1/compliance/apps/projects/{project_id}`, come in two kinds, and the boolean `is_coordinated` separates them. In a project where it is false, the conversations are chats. In a project where it is true, called a coordinated project below, the conversations are remote sessions. Four other fields change their meaning or their possible values with this flag.

The first is `chats_count`. Despite its name, it counts the project's conversations of either kind: its chats or, in a coordinated project, its remote sessions, counted up to 5,000. Its companion `attachments_count` gives the number of attachments that the project contains.

Visibility is reported by `is_private`. A false value makes the project visible to all members of the organization, while a true value limits access to the creator and specified collaborators. A coordinated project always reports true.

Deletion appears in `deleted_at`, which holds the date-time at which an end user deleted the project and is null otherwise. A coordinated project always reports null here.

Finally, `created_at` and `updated_at` are the date-time stamps of the project's creation and of its last update. In a coordinated project, `updated_at` advances only when the project's own record changes. Someone sending a message in one of the project's remote sessions leaves it where it was.

| Field | When `is_coordinated` is true |
|---|---|
| `chats_count` | counts remote sessions |
| `is_private` | always true |
| `deleted_at` | always null |
| `updated_at` | not moved by session messages |